`client.beta.organization.claude_tag.bundles.plugins.retrieve` in the Anthropic Python SDK reads the plugins of a Claude Tag Bundle, which loads them into Claude's Slack sessions. It takes the Bundle's `capp_` ID, and the result exposes `plugin_ids` for iteration. The method belongs to the beta Claude Tag API for Claude Enterprise organizations.

```python
client = anthropic.Anthropic()

result = client.beta.organization.claude_tag.bundles.plugins.retrieve(
    "capp_011CZkZjLP1cWxj5EtMmdgbq"
)

for plugin_id in result.plugin_ids:
    print(plugin_id)
```